A conference-planning product splits its work among a venue scout, a catering researcher and a schedule builder, each running on a different model. The product manager asks for $5 per helper so that the venue scout cannot use up everything.

Claude Managed Agents offers no such split. In a multiagent session, where an agent delegates to a roster of other agents working in threads, one session budget is shared across all threads and there are no per-thread caps. The developer sets a single ceiling at creation, in cents, such as this Python argument for $15.00:

```python
budget={
    "type": "limit",
    "max_list_cost": {"amount": "1500", "currency": "USD"},
}
```

Each thread's consumption is priced at the list price of its own served model and counts toward that one total. Threads pause independently, each at its next model request, and the final cost can pass the cap by at most one request per running thread.